**Q: I've maintained open source for years, so before I spend a weekend on this: would Anthropic's claude-desktop-buddy merge a tidy refactor, a dependency bump, or maybe a new pet? And what if my change is borderline?**

None of those would be merged. The CONTRIBUTING.md of anthropics/claude-desktop-buddy, Anthropic's reference firmware for an ESP32 desk pet, lists what the repository won't take:

- New features, new pets and new screens
- Ports to other boards, which should be forks
- Refactors, style changes and dependency bumps

It will take corrections to the protocol document `REFERENCE.md` and fixes for bugs that stop the device from pairing, rendering or booting without a crash. On borderline changes, the file says: "If you're unsure which bucket something falls in, it's likely the second one." The second bucket is the list of changes that won't be accepted.